Adding a new breakout is the extension process in Anthropic's agent-sdk-workshop repository. A breakout is an agent scenario with its own config, mock data and README that workshop attendees run and improve. The existing breakouts cover chief-of-staff, customer-support, SRE and account intelligence agents. When an author wants an agent for any use case outside those four, a new breakout is how that agent gets built and made available to attendees.